The automatic classifiers attached to Claude's computer use tool scan what the tool returns, screenshots for example, for potential prompt injections, meaning commands planted in content. On a hit, they steer the model to check whether the instruction really came from you before it acts. You can opt out by contacting support at https://support.claude.com/en/ if the protection doesn't suit your case, such as one with no human in the loop. Other security precautions remain important while the classifiers are on.